Someone who wants a link that starts a session on a remote machine over SSH should look to Claude Desktop, not to Claude Code's terminal deep links. A Claude Code `claude-cli://` link always opens its session locally, in a new terminal window on the computer where it was clicked. Opening a Desktop session on an SSH connection from a shared link is a Claude Desktop feature, and the Desktop app takes care of its own links, which use the separate `claude://` prefix.